**Getting a 403 from Claude on Google Cloud: is Anthropic rejecting me?**

*My service calls Claude Models on Google Cloud (Anthropic managed) and gets HTTP 403. I assumed Anthropic does all the access checks, so should I be looking on their side?*

Look at your Google Cloud IAM permissions first, because Google Cloud handles access for this offering. Its gateway at `claude.googleapis.com` does three things for each request:

1. It checks your Google Cloud credentials.
2. It checks that the caller holds the IAM permission that the request needs.
3. It forwards the request to Anthropic, which validates it.

A caller that lacks the required IAM permission gets an HTTP 403 error from Google Cloud at the second step. In that case, grant the calling identity an IAM role that includes the permission.